Eight named components accompany the connector in one Claude marketplace plugin for contractor payments. Payments are covered by checking-payments and creating-draft-payables. Contractors and their onboarding are covered by finding-contractors, onboarding-contractors and outstanding. The connection is handled by connect and troubleshooting-connection, while using-wingspan-tools holds the rules shared by all tool calls. Together with the connector, these make up what is included in the Wingspan plugin.